# Decision guide: do Claude Fable 5.2's thinking and tool choice rules break my code?

Two Messages API rules govern every Claude Fable 5.2 request. The first is that adaptive thinking is always on. The second is that forced tool use isn't supported. How much work they cause depends on the model you are leaving.

| Current model | Always-on thinking | No forced tool use |
| --- | --- | --- |
| Claude Fable 5.1, Claude Mythos 5.1, Claude Opus 5.6, Claude Opus 5.5 | No change | No change |
| Claude Fable 5, Claude Mythos 5 | No change, already always on | Breaking |
| Claude Opus 5 or an earlier Claude Opus model | Breaking | Breaking |

**If the thinking rule breaks your code:** Look for `thinking: {"type": "disabled"}` and for `thinking: {"type": "enabled"}` with `budget_tokens`. Claude Fable 5.2 rejects each with a 400 error. Either leave `thinking` out or send `{"type": "adaptive"}`. Thinking depth is then set through the effort parameter.

**If the tool choice rule breaks your code:** Look for a `tool_choice` of `{"type": "any"}` or `{"type": "tool", "name": "..."}`, both of which return a 400 `invalid_request_error`. When the goal was JSON that matches a schema, the replacement depends on your organization:

* Without customer-managed encryption keys, choose one of the two structured outputs features. Strict tool use means keeping `tool_choice: {"type": "auto"}` and setting `strict: true`. JSON outputs are the alternative.
* With customer-managed encryption keys, structured outputs aren't available for Claude Fable 5.2 or Claude Mythos 5.2. Strict tool use and JSON outputs are both ruled out, so omit `strict` and have your own code validate the tool input.